A paralegal returns from a week of leave and expects a pile of faxes. She wants to see what is there, open certain pages and clear out what is no longer needed, and she wonders whether the plugin her firm added to Claude has anything for those jobs.

Fax.Plus, a plugin that brings cloud-based fax to Claude, names its tools in its Claude marketplace listing. Six have names about faxes themselves: `list-faxes`, `get-fax`, `get-fax-report`, `get-fax-thumbnail`, `delete-fax` and `bulk-update-faxes`. Two more are file tools: `get-file` and `get-file-page`.

Judging by the names, listing, retrieving, deleting and updating in bulk are all represented, which lines up with her backlog. The listing gives the tool names without descriptions or parameters. It does say that viewing received faxes happens through natural conversation, so she can ask for them in ordinary words.